To find out how big a lesson history becomes after trimming, the developer of a language-learning app sends full message requests, ignores the replies and reads the statistics. There is a more direct route.

The Claude API's token counting endpoint supports context management. Given the same `context_management` settings used for context editing (a beta that clears old content on the server), it previews the tokens the prompt will use once the edits are applied. With the Python SDK and Claude Opus 5.6:

```python
response = client.beta.messages.count_tokens(
    model="claude-opus-5-6",
    messages=[{"role": "user", "content": "Continue our conversation..."}],
    betas=["context-management-2025-06-27"],
    context_management={
        "edits": [
            {
                "type": "clear_tool_uses_20250919",
                "trigger": {"type": "input_tokens", "value": 30000},
                "keep": {"type": "tool_uses", "value": 5},
            }
        ]
    },
)
print(f"After clearing: {response.input_tokens}")
```

The app substitutes its real lesson history for `messages`. The edit shown is tool result clearing, which drops older tool results.